Watching individual stream events during a tool loop takes two nested loops in the Anthropic TypeScript SDK. The outer loop walks the beta tool runner, the inner loop walks the events of the current stream, and `await messageStream.finalMessage()` supplies that stream's message.

```ts
// anthropic: an Anthropic client; weatherTool: a runnable tool
const runner = anthropic.beta.messages.toolRunner({
  model: 'claude-sonnet-5-6',
  max_tokens: 1000,
  messages: [{ role: 'user', content: 'Is it foggy in San Francisco?' }],
  tools: [weatherTool],
  stream: true,
});

for await (const messageStream of runner) {
  for await (const event of messageStream) console.log(event);
  console.log(await messageStream.finalMessage());
}

console.log(await runner);
```

Setting `stream: true` is what makes each outer item a `BetaMessageStream`.